Sofia sells shoes online and has drafted a long prompt describing her creator's bedroom: cream walls, a plant, soft daylight. The selfie already shows all of it, and she wonders whether spelling it out helps.

The QuickDesign skill tells Claude to do the opposite for UGC images, those meant to look like real creator posts. By default, every such `nano-banana-2` prompt starts with `Edit @Image1: ...`, not `Compose ...`, where `@Image1` is the selfie. When the segment's setting matches the selfie's setting, the prompt lists no scene tokens, meaning descriptions of the room, and trusts the reference. The skill says `nano-banana-2` reads such descriptions as a new scene and repaints it, so drift accumulates. Its example describes only what is new:

```
Edit @Image1 to add a beige low-top sneaker matching @Image2 EXACTLY,
held with both hands at chest level. Keep the room, lighting, outfit,
hair, makeup, jewelry, and pose framing unchanged from @Image1.
```